Adspirer Ads & Performance Marketing Agent, a Claude marketplace plugin, names several campaign optimization tasks in its listing. It handles keyword research and match types and harvests converting search terms. It prunes "the negative keywords, ASINs and placements draining budget," where an ASIN is Amazon's product identifier. The listing also says that Adspirer manages bids and budget pacing and shifts money toward what converts.